**Installation step on Linux and WSL2 for Claude Code's HIPAA settings**

Preparing Linux or WSL2 computers for the Claude Code HIPAA settings example involves installing software as well as editing `settings-hipaa.json`, the file that gets deployed as `managed-settings.json`. The pre-deployment steps in `examples/settings/README-hipaa.md` of the anthropics/claude-code repository name two things to install on those platforms: bubblewrap and socat.